Designing a cookbook overwhelms the single assistant at a small publisher. It converts measurements, drafts headnotes and builds the index, and the editor would like it to pass pieces along to others and sometimes get a second opinion.

The `multiagent` field of an agent in Claude Managed Agents (beta, header `managed-agents-2026-04-01`) fits this need. It lets the agent hand work to other agents in two ways, as subagents or in dynamic workflows, and it optionally lets the agent consult an advisor model.

One default deserves attention. With the `multiagent_20261001` type, dynamic workflows are on unless the developer disables them, so a publisher that does not want them has to switch them off. The field is optional, and the documented example agent, created without it, comes back with `"multiagent": null`.